The `zoom-video-sdk-unity` skill, part of the Zoom plugin for Claude in anthropics/knowledge-work-plugins, names two uses in its description. One is building custom video session experiences on Unity. The other is mapping the state of a Unity scene and its UI to the events of the Zoom Video SDK. The frontmatter puts it this way:

```yaml
description: |
  Zoom Video SDK for Unity wrapper integrations. Use when building custom Unity-based
  video session experiences and mapping Unity scene/UI state to Video SDK events.
```